`outcome_id` (Java: `outcomeId`; PHP: `outcomeID`; C# and Go: `OutcomeID`) identifies an outcome in Claude Managed Agents, which is in beta. An outcome is an end result that a grader scores against a rubric. The client starts one by sending a `user.define_outcome` event, and the session echoes that event on receipt with the `outcome_id` and a `processed_at` timestamp included. The field appears again on the `span.outcome_evaluation_start`, `span.outcome_evaluation_ongoing` and `span.outcome_evaluation_end` events that follow, with values such as `outc_01a...`.